Kwame types fast and dislikes stopping to choose from pop-up lists. He also reuses names, so two of his live Claude Code sessions both go by `tests`. When he wants one of them told that a fixture changed, he worries the note will land in the wrong place.

Claude Code's cross-session messaging, which carries text from one of his sessions to another, handles both points. An `@` mention of a session (Claude Code v2.1.232 or later) can be typed out in full without using the typeahead picker:

```text
Let @tests know the user fixture changed
```

If more than one live session answers to the name he mentioned, Claude asks him which one he means before it sends anything. Kwame answers the question, and the message goes to the session he chose.